A support-tools developer at a phone company wants failed lookups to come back as readable explanations that say what went wrong. In the complete example server of Anthropic's mcp-builder Python guide (anthropics/skills repository), the tool body sits inside a `try` block, and failures are returned as error strings:

```python
except Exception as e:
    return _handle_api_error(e)
```

The shared `_handle_api_error` helper picks the message by failure type:

- 404: "Error: Resource not found. Please check the ID is correct."
- 403: "Error: Permission denied. You don't have access to this resource."
- 429: "Error: Rate limit exceeded. Please wait before making more requests."
- `httpx.TimeoutException`: "Error: Request timed out. Please try again."

Any other `httpx.HTTPStatusError` produces "Error: API request failed with status" followed by the code. Every remaining exception yields "Error: Unexpected error occurred:" and the exception's type name.